To review later how tool calls were evaluated in a Claude Managed Agents session, a client logs two values from each tool-use event: a `type` and a `reason_code`. Either one may hold something the client does not recognize, and that should not be treated as a failure. Known values, such as the reason codes `'high_risk'` and `'indeterminate'` on calls the server denied under the `auto` policy, can get their own branches, while the rest are passed through. Both values come from `event.evaluation`.